C# is the one Anthropic SDK where `ANTHROPIC_FOUNDRY_BASE_URL` is not an alternative to the resource name for Claude in Microsoft Foundry; the other SDKs can read the full URL from that variable. The choice behind it is between a short name that the SDK expands into `https://{resource}.services.ai.azure.com/anthropic/` and a complete URL that you provide. The short name is the `resource` parameter (environment variable `ANTHROPIC_FOUNDRY_RESOURCE`), the complete URL is `base_url`, and since they are mutually exclusive, you set only one.